# Code review: a corporate launcher for `/resume` in Claude Desktop

A corporate launcher is a program on an SSH host that starts Claude Code. This one is meant to support `/resume`, which lets Claude Desktop 6.28899.6 or later continue a Claude Code session saved on a Linux or macOS host on Amazon Bedrock. These are the lines under review:

```sh
echo '{"launcher":"starting"}'
export ANTHROPIC_BEDROCK_BASE_URL="https://gateway.example.com"
shift   # discard the first argument
```

**Line 1: remove the braces from standard output.** Claude Desktop checks the provider with `auth status --json` before it lists sessions, when the user selects one, and at the first message. The launcher has to pass those arguments on and print no `{` or `}` of its own to standard output. The answer must also arrive within 33 seconds, or within 15 seconds before Claude Desktop 7.37095.0.

**Line 2: delete it.** Requests have to go straight to Amazon Bedrock. A resumed session doesn't start when the launcher points them at a proxy or gateway, and this variable does that.

**Line 3: don't discard what the launcher is given.** Every option and environment variable that it receives must be passed on, apart from the credential that it sets. Some of them hold the session to Amazon Bedrock, and keep the engine from using a system prompt or tool definitions that the session file records. Claude Desktop can't always tell when a launcher drops them, so the lack of an error proves nothing.

**Deployment.** Name the launcher in the host's Claude Code managed settings, and set `claudeCodeProcessWrapperEnabled` to `true` on the device. On Amazon Bedrock, a launcher that isn't named in those settings and locates Claude Code itself doesn't get `/resume`.